**We're cleaning up a Claude Tag Bundle. Surely deleting allow entries can only reduce what Claude can reach, and only deleting block entries is risky?**

Deleting either kind can give Claude more network access. In the Claude Tag API (beta, Claude Enterprise organizations only), the environment, meaning the sandbox Claude works in, might permit requests that the deleted domain entry was stopping.

The allow case is easy to miss. A default allow entry permits only `GET`, `HEAD`, and `OPTIONS`, and when an entry names a host but allows only some methods or paths, unmatched requests to that host are refused. Remove that entry, and a `POST` that it used to stop may succeed if the environment allows the host. Check the environment's network access setting before deleting allow or block entries.